The renewal-tracker skill's Mode 2 report, from the commercial-legal plugin in Anthropic's claude-for-legal repository, gives each urgency band its own table with the same six columns, then lists recommended actions:

```markdown
| Counterparty | Cancel by | Renewal date | Annual $ | Owner | Notes |
|---|---|---|---|---|---|
| [name] | **[date]** | [date] | $[n] | [email] | [notes] |

**Recommended actions:**
- [ ] [Counterparty] — ping [business owner]: do we want to keep this?
- [ ] [Counterparty] — pricing is uncapped; get a quote from an alternative before we lose leverage
```

The actions either ask the contract's business owner whether to keep it or, where renewal pricing is uncapped, call for an alternative vendor's quote.